**Q: New to single-cell work here. A colleague handed me a "CITE-seq" dataset, and I assumed that's just another name for scRNA-seq. Is it?**

Not quite, because scRNA-seq is only one of its two parts. CITE-seq combines scRNA-seq, which measures the transcriptome, with protein surface markers. The protein markers are measured as antibody-derived tags, abbreviated ADT. A CITE-seq dataset therefore holds two modalities: RNA and surface protein.

This is how CITE-seq is described in `citeseq_totalvi.md`, a reference in the scvi-tools skill of Anthropic's Bio-Research plugin (knowledge-work-plugins repository on GitHub). That reference analyzes such data with totalVI, a model that handles the RNA and the ADT measurements jointly.